Calls to `slack_send_message`, `slack_send_message_draft` or `slack_create_canvas` all fall under one set of writing instructions. Those three tools are listed as included cases of a broader rule, which reads "whenever composing, drafting, or helping the user write a Slack message". That rule is the trigger for `slack-messaging`, a skill in the partner-built Slack plugin kept in the GitHub repository anthropics/knowledge-work-plugins.